"Quiz, translation, and link cards on mobile" is the title of an entry in Anthropic's claude.com changelog, filed under the Claude product and the Mobile surface. It announced that the Claude apps for iPhone and Android can answer with quiz cards, translation cards and link cards like those on claude.ai. The entry described the cards as rolling out. Its screenshot shows a quiz card in the Claude iPhone app, with the wrong pick marked in red and the right answer, Oxygen, marked in green.